To find every claude.ai chat updated from a chosen date onward, a Claude Enterprise organization sends a Compliance Access Key in `x-api-key` and passes the date as a URL-encoded query parameter:

```bash
curl --fail-with-body -sS -G \
  "https://api.anthropic.com/v1/compliance/apps/chats" \
  -H "x-api-key: $ANTHROPIC_COMPLIANCE_ACCESS_KEY" \
  -H "anthropic-version: 2026-10-21" \
  --data-urlencode "order_by=updated_at" \
  --data-urlencode "updated_at.gte=2025-06-01T00:00:00Z" \
  --data-urlencode "limit=100"
```

No user filter appears, so the query spans all chats that the key covers. The endpoint is List chats in the Compliance API, and the parameter carrying the date is `updated_at.gte`.